Sofia, a sales coordinator, asks Claude Desktop to find where a client's discount came up in a private Teams chat. Claude returns an error containing an admin consent link, which puzzles her because it read one of her chats yesterday.

Searching and reading depend on different scopes in the local Microsoft 365 connector. The optional scope `ChannelMessage.Read.All`, which requires tenant-admin consent, lets the connector search Teams messages, including 1:1 and group chats, and list a channel's messages. Until it is granted, Teams message search returns that error even for 1:1 and group chats. In the meantime, Claude can still list her chats with `teams_list_chats` and read their messages with `read_resource`, using `Chat.Read`. Her administrator should obtain consent in Microsoft Entra before listing the scope in `scope`, because Entra otherwise refuses the whole token request (`AADSTS65001`).